Copying the quickstart value `http://127.0.0.1:8400` into a session's container is a mistake when you run production workers for a self-hosted Claude Managed Agents server, because it isn't an address at which the container can reach the server. Choose the server address from the container's point of view: it must be one that the container itself can connect to. Put that address in the container's `ANTHROPIC_BASE_URL`.